A developer maintains an internal questionnaire that steers project teams to the right Claude offering on AWS. The draft recommends the Anthropic-operated option for every project, whether a helpdesk bot or a report writer. She needs to know which answers should send a team elsewhere.

Two conditions point to Claude in Amazon Bedrock instead of Claude Platform on AWS: the organization requires FedRAMP High, or it needs AWS to be the sole data processor. Some organizations in regulated industries have these requirements.

The reason lies in who runs the service. Bedrock runs entirely on AWS-controlled infrastructure with AWS as the operating party, and AWS is the inference data processor. On Claude Platform on AWS, Anthropic operates the stack and processes inference inputs and outputs. The questionnaire should ask about both conditions and recommend Bedrock when either answer is yes.